After an upgrade, a release engineer checks whether her rules for silencing expected warnings on long build commands still behave the same. She worries that some rules may have stopped matching.

The relevant change in the Anthropic Sandbox Runtime dates from v0.0.76. For an invocation wrapped without a `commandId` (an optional per-invocation id), the `command` that a violation reports is the whole command, where it used to be the first 100 characters. The text that `ignoreViolations` command patterns are matched against is now the whole command too.

A pattern can therefore only suppress more than it did before, never less. Her existing rules keep matching, and what she should look for is a pattern that now matches text beyond character 100. Only the attribution key, under which violations are stored and looked up, is cut to 100 characters.